**Q: `claude remote-control` is running in my project folder. Where do I click on my other device to start a session there?**

That depends on the device. Claude Code Remote Control runs the new session on your own computer, so the computer has to be awake first.

In a browser at claude.ai/code, open the environment selector. Choose your computer or folder under **Remote Control**, or your computer under **Other machines**. If you picked a computer and want a different folder, click the folder shown beside the selector.

In the Claude app, open the **Code** tab, tap your computer in the **Devices** list, and choose the folder.

On either device, send your first message once the folder is selected.